Lucía looks after IT for a publishing house. An editor's team is launching a new tool on the Claude API, and Lucía has been asked to add a service account for it. First she wants to see which ones the organization already has, so that she doesn't make a duplicate.

Both jobs use one path in the Claude API and differ only in the HTTP method. To see the existing service accounts, she sends:

```
GET /v1/organizations/service_accounts
```

To create a new one, she sends:

```
POST /v1/organizations/service_accounts
```

Each request must carry an OAuth access token with the `org:admin` scope. An Admin API key is not accepted for either. Lucía can obtain the token with `ant auth login --scope org:admin` or through a workload identity federation rule.